# Questions from Client Maintainers about MCP-Served Skills

These answers concern the Model Context Protocol (MCP) Skills Extension, SEP-2640, which lets servers deliver Agent Skills (directories of workflow instructions built around a `SKILL.md` file).

**Can I implement straight from the SEP text?**
Treat it as background. SEP-2640 was created on 2026-04-23 as an Extensions Track proposal on behalf of the Skills Over MCP Working Group, and its status is Final. It records the design as accepted and is not updated for later protocol changes. Authoritative requirements are in the current MCP specification and its changelog.

**Does MCP have its own variant of the skill format?**
No. The extension covers only the transport binding. Directory structure, YAML frontmatter, naming rules and progressive disclosure (how a host stages content into context) all come from the Agent Skills specification, without redefinition, restriction or extension.

**What happens when the Agent Skills specification is revised?**
Future revisions apply automatically to skills served over MCP.

**And if a revision breaks compatibility?**
Two obligations of different strength apply. Clients MUST honor whatever backwards compatibility mechanisms the Agent Skills specification provides. Clients SHOULD also keep supporting the specification in the form it had before the incompatible change.

**My host already loads skills from disk. How much differs for remote ones?**
That depends on how it handles resources. The extension adds three methods, `skills/list`, `skills/get` and the optional `resources/directory/read`, and relies on existing protocol surface for the rest. A host that already presents MCP resources as a virtual filesystem can therefore consume an MCP-served skill exactly as it consumes a local one.